**Internal hostnames and IP allowlists that break MCP tunnel sign-in**

Sign-in to a tunneled MCP server in Claude Enterprise fails when a public authorization server filters by source IP and rejects Anthropic's outbound addresses. It also fails in the usual private case, where the authorization server advertises internal hostnames. Unless configured otherwise, Claude takes its OAuth URLs from `/.well-known/oauth-protected-resource` on the MCP server and from the authorization server's own metadata. You can fix either failure by editing those documents to name a tunnel hostname for Claude, called split metadata, or by storing the URLs on the connector, called Tunnel OAuth configuration.